**A colleague told me the Lloyd plugin for Claude is basically just forum discussions from The L Suite. Is that all there is in it?**

No, discussion threads are only one of five kinds of material that The L Suite names. By The L Suite's account, the in-house counsel knowledge available through Lloyd includes:

- 2,000+ annual discussion threads
- 300+ playbooks
- 3,000 shared documents/artifacts
- 2,000+ hours of video content
- 10,000 unbiased pieces of outside counsel and vendor feedback

The thread count is an annual figure. All of these numbers, and the word "unbiased," are The L Suite's own claims in its Claude marketplace listing for Lloyd, which is available to members of The L Suite only.